The `reference_id` on an `inference_hooks_request_denied` activity leads from the Activity Feed back to your own verdict store. In Inference hooks, available only to Claude Enterprise organizations, your AI security server (the HTTPS service that allows or denies requests) returns a `reference_id`, and Anthropic's record of the denial carries it. Tracing takes two steps. Read the `reference_id` from the activity, then search your stored verdicts for the one saved with the same value. The lookup works only if your server stored each verdict together with its `reference_id`.